**Q: What are my options for supplying document data in a `user_message` initial event on `anthropic_beta_deployment`? Some of our inputs are PDFs and some are hosted online.**

The `source` of a `document` block has four forms in the Anthropic Terraform provider:

- `base64` takes base64-encoded document `data` together with a `media_type`, the document's MIME type, such as "application/pdf".
- `file` takes the `file_id` of a previously uploaded file.
- `text` takes plain text content in `data`.
- `url` takes the `url` of the document to fetch.

An encoded PDF and a hosted document are written like this:

```terraform
source = { base64 = { data = "<base64-encoded data>", media_type = "application/pdf" } }
```

```terraform
source = { url = { url = "<URL of the document>" } }
```